**`CronDelete` in the TypeScript Agent SDK**

`CronDelete` deletes a scheduled cron job. Its input has one required field, the string `id`, whose value is the ID that `CronCreate` returned when the job was scheduled. `CronCreate` is the tool that schedules a prompt on a 5-field cron schedule in local time.

```typescript
type CronDeleteInput = {
  id: string;
};
```